A support ticket lands on Hana's desk at a software consultancy. It quotes the ID of a single domain entry in the organization's Claude setup and asks what is stored there. Her existing script pulls every entry and filters them, which seems wasteful when she already knows the ID.

To read one domain of a Claude Tag bundle, the Anthropic TypeScript SDK offers the beta method `retrieve`. A bundle is an organization-level Claude Tag resource, and each of its domains has its own ID.

```ts
const domain = await client.beta.organization.claudeTag.bundles.domains.retrieve(
  domainID,
  { ...params },
);
```

`client` is the SDK client and `params` stands for the request parameters. The request is GET /v1/organizations/claude_tag/bundles/{bundle_id}/domains/{domain_id}, and Hana receives a `BetaClaudeTagBundleDomain`. The first positional argument is `domainID`, even though the path also contains {bundle_id}.